Automated Claude summaries keep landing every morning at a sailing-school booking company, started by a developer who can no longer reach the organization from his network. The owner wants them stopped and wonders whether to halt his runs or everyone's.

A Claude Enterprise IP allowlist (beta) doesn't stop a blocked user's cloud scheduled tasks, so this takes a separate step. For one user, new runs end when the user is removed from the organization or loses any custom roles that give them the scheduled tasks permission.

For every member, an owner turns off the **Scheduled tasks** setting in claude.ai: under **Organization settings**, on the Capabilities settings page (https://claude.ai/admin-settings/capabilities), in the **Remote sessions** section. One exception remains after that switch: scheduled tasks that belong to Claude in Slack can keep running.